The fourth §512(g)(3) element in the takedown skill of Anthropic's claude-for-legal ip-legal plugin covers jurisdiction and service. In a DMCA counter-notice, the subscriber must consent to the jurisdiction of the federal district court for the district where the subscriber's address is located. A subscriber outside the US consents instead to any district in which the service provider may be found. The subscriber also has to accept service of process from the person who provided the notification, or from that person's agent.